**Why Claude can't type into a terminal through computer use**

When Claude controls the screen from Claude Desktop, it can click and scroll in a terminal or IDE, but typing and keyboard shortcuts are unavailable there. That limit is the **Click only** tier. Browsers and trading platforms are more restricted: Claude just sees them in screenshots, under **View only**. In most other apps it can click, type, drag, and use keyboard shortcuts, which is **Full access**. These three computer use tiers follow the app's category and cannot be changed.